The `thinking` parameter of the Claude API (`Thinking` in the C# and Go SDKs) is the first thing to change when moving a request from extended thinking, with its manual budget, to adaptive thinking. Set it as shown and include no `budget_tokens`:

```text
thinking: {type: "adaptive"}
```

Adaptive thinking is supported on Claude 4.6 and later models and Claude Mythos Preview. On models where thinking is always on or on by default, the field can be omitted instead.